Seeing inherited values straight from a write isn't possible in the Claude Tag API (beta; Claude Enterprise organizations only). Setting up a Slack channel or updating a channel or workspace returns stored values every time, and adding `include_inherited` to such a request gets a `400`, as does any non-boolean value for the parameter. Use a separate `GET` with `include_inherited` set to `true`. If that read fails with `503`, the API was unable to read a level such as the workspace, so retry it.